**Catching proofs that prove too much or restate the claim**

When a competition proof, applied to a well-known object like ζ or quadratic reciprocity, would settle something still open about it, the proof is taken to contain a gap. A second warning sign is tautology: feeding the proof's intermediate identities back into a step described as a "remaining gap" yields the original claim again. Verifier agents in Anthropic's math-olympiad plugin test for both failures. The math-olympiad skill numbers the first check pattern #4 and the second pattern #18.